**Q: How do I make a per-user credential store for Managed Agents in Go, and tag it with my own user ID?**

Create a vault, the Claude Managed Agents object that holds credentials for MCP servers. In the Go SDK the call is `client.Beta.Vaults.New`, under the beta namespace:

```go
vault, err := client.Beta.Vaults.New(ctx, anthropic.BetaVaultNewParams{
    DisplayName: "Alice",
    Metadata:    map[string]string{"external_user_id": "usr_abc123"},
})
if err != nil {
    panic(err)
}
```

`DisplayName` is a plain Go string here, so don't wrap it in `anthropic.String`. `Metadata` is a `map[string]string`, and an entry such as `external_user_id` links the vault to the matching user in your own system. The returned `vault.ID` is what you use afterwards to add credentials and to attach the vault to sessions.